Priya runs operations software for a shipping company and is building two features on Claude through Google Cloud's Vertex AI. The first always does the same thing: take an invoice, pull out the totals, write a summary. The second is an assistant that staff can ask almost anything, and she has no idea in advance which steps a request will need.

Claude Academy's course on Claude with Vertex AI separates these two cases. A workflow, meaning a structured sequence of steps that the developer defines, excels when the exact steps needed to complete a task are known. That fits the invoice feature. An agent, where Claude receives a goal and a set of tools and works out how to combine them, shines when the path forward isn't clear. That fits the staff assistant. Priya should build the first as a workflow and the second as an agent.